Olumide, who coordinates research at a manufacturing company, spotted a clever workflow in his team's Claude usage analysis and wants to ask its author to demo it. An Owner changed a setting so that names could be seen, yet the session still reads "User."

That is expected in smart reports, the Claude Enterprise feature that analyzes how a team uses Claude. With the "Allow attribution to individual users" toggle on, drilldowns into sessions continue to show "User" by default. What changes is that the person viewing the report gets an in-report control to reveal member names and session IDs. Olumide uses that control to find the author.

Each reveal is logged. The toggle sits in the Analytics section of Organization settings > Capabilities and is off by default. Smart reports aren't designed for evaluating individual performance or making employment decisions.